**Worked example: preparing a message test with three Automations.app skills**

Suppose a marketer wants to try a new advertising message on paid social and has added PPC & Paid Media Skills - Automations.app from the Claude marketplace. The plugin, made by Automations.app, contains 12 agent skills for PPC (pay-per-click) and paid media. Its listing gives their range as paid search, paid social, media buying, budget forecasting, campaign QA, creative testing, conversion measurement, attribution, and cross-channel optimization. Three of the skills match this marketer's needs. The order below is one illustration and is not a required sequence.

**Step 1: draft the creative.** The marketer starts with `ppc-ad-creative-brief`. As the listing describes it, this skill drafts a differentiated ad creative matrix for either paid search or social. The draft has two stated properties: verifiable claims and a testable message.

**Step 2: design the test.** With a testable message drafted, the marketer turns to `ppc-ab-test-design`. The skill designs three kinds of paid-media study: A/B tests, holdouts, and lift analyses. It designs them with guardrails and with predeclared decisions, so the decisions are set down ahead of time.

**Step 3: plan the money.** For budget planning, the marketer uses `ppc-budget-forecast`, which builds low/base/high media forecasts, budget allocations, and pacing plans. The listing attaches a limit to this skill: it works without changing spend.

After the three steps, the marketer holds a drafted creative matrix, a test design and a set of budget plans, and the forecast skill has left actual spend as it was.